**Briefing: origin and license of the aiohttp transport in the Anthropic SDK for Python**

**What the component is.** `DefaultAioHttpClient` in the Anthropic SDK for Python is backed by an aiohttp-based transport, and that transport comes from a third-party library named httpx-aiohttp. The repository anthropics/anthropic-sdk-python includes a vendored copy of the library, that is, its code placed directly in the SDK's tree, at `src/anthropic/_vendor/httpx_aiohttp/`.

**Who holds the copyright.** The upstream project is at https://github.com/karpetrosyan/httpx-aiohttp, and the SDK's copy is version 0.2.0. Its copyright notice reads © 2025, Karen Petrosyan.

**Which license applies.** httpx-aiohttp is licensed under BSD-3-Clause, and the full text is in the `LICENSE` file inside the vendored directory. The SDK's README separately states that the project itself is licensed under the Apache License, Version 2.0, with versions released before the change from the MIT License, and third-party contributions merged before it, remaining under the MIT License.

**Why it is copied.** NOTICE.md in the vendored directory says that the SDK carries the code instead of depending on the package so that the `aiohttp` extra, an optional dependency group, resolves from any package index.

**What the credit does not mean.** The same file limits the meaning of its attribution: "Attribution here records provenance only. Nothing in this SDK is endorsed or promoted by the authors of httpx-aiohttp."